One newsroom platform offers three features on Claude Fable 5.2: tagging thousands of wire stories against a fixed topic list, a chat where reporters polish paragraphs, and an overnight agent that investigates public spending data. All three share one setting, so tagging feels expensive. The fix is to choose the `effort` level, which governs thinking, tool calls, turn time, and token use, separately for each workload:

* `low` fits quick back-and-forth, well-specified tasks, and high-volume work, so it goes to tagging.
* `medium` fits chat, interactive coding, and everyday knowledge work, so it goes to the editing chat.
* `high` fits research, hard coding, agentic work, and long unattended runs, so it goes to the overnight agent. Its turns take noticeably longer than at `medium`.

`high` is the Claude API default for Claude Fable 5.2, and each move away from it should be tested against the newsroom's evals.